**The 401 in `RUN_ERROR` in the copilot-kit-ag-ui demo**

A `RUN_ERROR` event containing a 401 is the expected result when the copilot-kit-ag-ui demo server, from Anthropic's claude-quickstarts repository, runs with stub credentials and receives this request:

```
POST :8799/api/copilotkit/agent/financial-assistant/run
```

The request reaches the AG-UI adapter and then fails with a 401 from Anthropic, reported in the SSE (server-sent events) stream. According to the demo's `verify` skill for Claude Code, that 401 proves the full path from the route to the SDK.